**`allow_package_managers: true` belongs in the environment, not the agent**

`allow_package_managers` is a networking setting of a Claude Managed Agents environment, the sandbox config that agents share. Under `limited` networking, a job that installs packages needs it set:

```yaml
allow_package_managers: true
```

Leave it out for jobs that install nothing, since `limited` networking is meant to allow only what the job needs. Declared MCP servers and the sites used by web tools have their own settings, `allow_mcp_servers` and `allowed_hosts`.